**Q: When Claude searches the web or opens a link from PowerPoint, what shows up in our OpenTelemetry collector?**

In every Claude for M365 add-in, tool inputs include the words of a web search and the full address of a page Claude fetches, provided that call has a tool span. The recorded address keeps any query string and leaves out a user name, a password, and the part after `#`. The values of a few signature and credential parameters, such as `sig`, are replaced by `REDACTED`, and all other parameters are recorded as written. Text that is not an `http` or `https` address is not recorded. A collector delivered by an administrator-managed settings document receives tool inputs only if that content category is selected.